**Supplying npm dependencies to plugin hooks and MCP servers**

Hooks or MCP servers that import npm packages won't have those packages installed for them when the plugin comes from an organization's marketplace, since Claude Desktop on 3P skips `npm install` for such plugins. The plugin's author therefore delivers the dependencies as part of the plugin. That means committing the plugin's `node_modules` folder to the marketplace's git repository, or adding `node_modules` to the zip archive when the marketplace is served over HTTPS.